**`external_storage_in_workspace_policy`: cause and fix**

`external_storage_in_workspace_policy` explains a failed Admin API delete of an External Storage, the record Anthropic keeps of your Google Cloud Storage bucket for customer-owned storage in Enterprise Frontier Safeguards (beta). You read it from `error.details.error_code`. The cause is that your organization's policy lists the bucket. The fix has two steps in a fixed order: remove the bucket from the policy in the Claude Console, then send the same delete request again.